The install's name does two jobs when Argo CD deploys a Claude Enterprise MCP tunnel stack to Kubernetes. It becomes the name of the Argo CD Application, and it identifies the namespace set as that Application's destination. Be careful not to take over an Application that already manages a running tunnel stack: reusing it replaces that stack.